Proving ownership of an email domain does not by itself bring that domain's users into a Claude Enterprise organization. The proof of ownership is called verifying the domain. A second, distinct action is needed so that anyone signing in with the domain's address is routed into the organization and all later sign-ups fall under its controls. This second action, which cannot be undone, is domain claiming.